File viewing and editing in the Claude API are offered through one Anthropic-defined tool. A developer who wants to limit how much a `view` command returns can add the optional `max_characters` field to its declaration. Java code declares the tool with the `ToolTextEditor20250728` builder from `com.anthropic.models.messages`, a naming pattern that other statically typed SDKs share. In raw JSON, this text editor tool is named `str_replace_based_edit_tool`:

```json
{"type": "text_editor_20250728", "name": "str_replace_based_edit_tool"}
```